Claude Fable 5.2 (`claude-fable-5-2`) was released by Anthropic on November 9, 2026, and its status is Active (latest). Its retirement will come no sooner than November 9, 2027, one year after the release date. That 2027 date marks the earliest possible retirement of Claude Fable 5.2 and is not a fixed shutdown day.